**How Claude Desktop on macOS reads a user's SSH configuration**

An administrator watching a Mac may see Claude Desktop start an `ssh` process that connects to nothing. When no OpenSSH installation has been pinned through the `sshClientPath` setting, the app reads the user's SSH configuration this way for its SSH remote sessions. The program it runs for that purpose is `/usr/bin/ssh`.